**Old tutorial says to hand Claude a thinking budget**

*The guide I'm following sets a fixed token allowance for reasoning. Is that still how the newest Claude models work, or is the guide dated?*

Your guide describes extended thinking, the manual `budget_tokens` mode found on earlier Claude models. Claude Opus 5.5 works differently. It uses adaptive thinking: the model itself decides how much to think, and you steer that decision with the effort parameter.

Adaptive thinking is always on for Claude Opus 5.5, and the same holds for Claude Fable 5.2, Claude Opus 5.6 and Claude Sonnet 5.6. Claude Haiku 5.5 has adaptive thinking too, but it is listed simply as "Adaptive", without the "always on" label the other four carry.